**Handing a codebase investigation to a separate helper**

Priya joined a logistics company last week, and each time she meets an unfamiliar module she types the same three requests into Claude Code: find the files, read them, summarize with references. A skill, which is a `SKILL.md` file of instructions, can hold that routine, and `context: fork` runs it in an isolated subagent. The built-in Explore agent suits the job because its tools are optimized for codebase exploration.

```yaml
---
name: deep-research
description: Research a topic thoroughly
context: fork
agent: Explore
---

Research $ARGUMENTS thoroughly:

1. Find relevant files using Glob and Grep
2. Read and analyze the code
3. Summarize findings with specific file references
```

The skill's content becomes the subagent's task. The subagent doesn't see Priya's conversation history, and Explore starts without CLAUDE.md files, so everything the research needs has to be written in the `SKILL.md` itself.